Will Anthropic revise a Claude model in place after it has been released under an ID? It will not: neither the weights nor the configuration behind an existing ID, such as `claude-opus-4-8`, gets changed. Serving infrastructure around the model is a separate matter and can change over time. When an updated version of the model itself becomes available, it ships under a new model ID.